A freelance developer named Tomasz inherits an old Django project. He first wants Claude to look around and propose an approach. Once he agrees with the approach, he wants file changes to go through without approving each one by hand.

The Python Agent SDK covers both stages with permission modes, the settings that control tool execution. `"plan"` is planning mode, in which Claude explores and plans, so it suits the first stage. `"acceptEdits"` accepts file edits automatically, which suits the second. For ordinary runs where he wants neither, `"default"` gives standard permission behavior. He sets the mode through `permission_mode` in `ClaudeAgentOptions` and passes the options object to `query()`.

```python
from claude_agent_sdk import ClaudeAgentOptions

survey = ClaudeAgentOptions(permission_mode="plan")
rewrite = ClaudeAgentOptions(permission_mode="acceptEdits")
everyday = ClaudeAgentOptions(permission_mode="default")
```